A personal key or a service account key covers the "other code" case when a legacy workspace key is replaced on Claude Platform. The case applies once two others are ruled out: a workload with an identity provider, which uses Workload Identity Federation, and code you run on your own computer, which uses CLI sign-in. A personal key acts as you and fits a tool that only you run. A service account key acts as a service account and fits a shared or unattended workload.